**Decision guide: judgment calls in the initiating-coverage valuation task**

Several choices in Task 3 (Valuation Analysis) of the initiating-coverage skill depend on the company being valued. The skill is in the equity-research plugin of Anthropic's `anthropics/financial-services` GitHub repository, and it guides Claude as follows.

**Which multiple leads the comparable-companies analysis?** Claude picks one primary multiple to apply to the target. If the company is mature, the typical choice is EV/EBITDA, meaning enterprise value over earnings before interest, taxes, depreciation and amortization.

**Does the target deserve a premium or a discount to its peers?** Any adjustment needs a justification. Claude sets the target's revenue growth and EBITDA margin beside the peer medians and considers its market position. The workflow's invented example finds growth and margin both in line with peers and keeps the median multiple unadjusted.

**Should precedent transactions be analyzed?** This analysis of past merger and acquisition (M&A) deals is Step 4, and it is marked optional. It belongs in the valuation only if M&A is relevant for the sector or company.

**How much weight does each method get?** The workflow gives typical ranges:

- Discounted cash flow (DCF) analysis gets 40-60%, with the higher end used when forecasts are reliable.
- Trading comps (multiples of comparable companies) get 25-40% and reflect market sentiment.
- Precedent transactions get 10-25%, and stay lower unless M&A is likely.

**How is a chosen weighting explained?** Each weight is paired with a reason. In the made-up example, high confidence in projections supports 50% for DCF and a robust peer set supports 40% for comps. Precedent transactions receive 10% because near-term M&A is unlikely.